An issuer's maximum lifetime, in Claude Platform's Workload Identity Federation, limits the incoming JWT's `exp` minus its `iat`. The default is 1 hour. Each issuer has its own value, which is configured in the Claude Console. Under the default, an identity provider token spanning 15 minutes satisfies the check and one spanning 6 hours does not. The quantity measured is the token's full span from issue to expiry, as stated in its own claims.